**`claude-sonnet-5-5` in the financial Skills notebook**

`claude-sonnet-5-5` is the model that the Claude Cookbook notebook "Claude Skills for financial applications" (October 15, 2025) uses for its Skills requests, which attach Claude's Excel, PowerPoint or PDF skills to a message. The notebook stores the ID in a Python constant and passes it as `model=MODEL` to `client.beta.messages.create`, together with `max_tokens=4096`.

```python
MODEL = "claude-sonnet-5-5"
```